**Pilot members stuck on `available` after a full rollout**

Imagine setting a plugin to `required` across a Claude Enterprise organization and finding that the former pilot group is still on `available`. In the Plugins API, members of a group with its own setting get that setting in place of the organization's value, and the two are not combined. The order for closing a pilot is to set the organization-wide value first and then clear the group's. Clear it by using the group's ID as `{target}`:

```
DELETE /v1/organizations/plugins/{plugin_id}/installation_settings/{target}
```